`design-handoff` is a skill in the design plugin of Anthropic's GitHub repository anthropics/knowledge-work-plugins. It generates developer handoff specs from a design. Its description says to use it when a design is ready for engineering and needs a spec sheet. That sheet covers layout, design tokens, component props, interaction states, responsive breakpoints, edge cases and animation details. The skill's instructions are in the file `design/skills/design-handoff/SKILL.md`.